**Do any Claude models share an upgrade guide, or is it strictly one per model? I'm assigning reading to my team and want to avoid giving two people the same document.**

One pair shares. On the Claude Platform "Migration guides" page, Claude Fable 5.2 and Claude Mythos 5.2 appear together in a single guide, and no other models on that page are combined. Claude Opus 5.6, Claude Sonnet 5.6 and Claude Haiku 5.5 are each covered individually. For your assignments, that makes four documents for five models. If one engineer takes Claude Fable 5.2 and another takes Claude Mythos 5.2, they will be reading the same guide; any other pairing of these models means two different guides.